**We're backfilling summaries for 30,000 archived articles with Claude, and my loop sends one Messages call at a time. Is there something better suited?**

Use the Message Batches API. It takes many Messages requests together and works through them asynchronously, so you collect the answers later and no call returns an immediate reply. Compared with your loop, the cost drops by 50 percent and throughput goes up, and most batches are done in less than 1 hour. The deciding question is whether you can wait for the output. An archive backfill has high volume and no need for immediate responses, which is the kind of job this API was built for.